When a Zoom RTMS client is ready to receive media, it tells the server by sending message type 7, named `CLIENT_READY_ACK`. Subscribing to events and unsubscribing from them are both done with one client message, type 5, called `EVENT_SUBSCRIPTION`. Event notifications come in the other direction, from the server, as type 6, `EVENT_UPDATE`. The partner-built Zoom plugin for Claude records all three values under the `RTMS_MESSAGE_TYPE` enum in its RTMS data-types reference.